**Building an internal dashboard of what each linked customer consumes**

A team that wants customer activity inside its own tooling doesn't have to copy numbers from the User profiles page of the Claude Console. With Linked billing, a beta feature of Claude Platform OAuth, every customer corresponds to a user profile, and usage per profile can be fetched programmatically. Expect those numbers to mix both payers, as the Console does: what the customer was billed for appears together with what you were billed for. The interface that serves this data is the Usage and Cost Analytics API, and it requires an Admin API credential.